**Q: My understanding is that creating a session in Claude Managed Agents makes the agent start working right away. Correct?**

Not quite. A session is one run: its sandbox is provisioned when you create it, but work starts on the first event. You create it with `POST /v1/sessions`, passing `agent`, `environment_id` and `title`. `vault_ids` and `resources` are optional, and a resource can be a `memory_store`, `file` or `github_repository`.

```bash
ant beta:sessions create --agent "$AGENT_ID" --environment-id "$ENV_ID" --title "first run"
```

Agents are versioned, and the form of the `agent` field decides which version runs. A plain string id uses the latest version. To pin a specific one, pass an object:

```json
"agent": {"type":"agent","id":"...","version":1}
```